**Q: Which paths count as "network paths" when Claude Code refuses a working directory? If I symlink a local folder to the share, does that get around it?**

A symlink doesn't help. The paths Claude Code refuses include:

* UNC shares such as `\\server\share`
* Local paths that lead to a network location through a symbolic link or junction
* Automount paths such as `/net/<host>`

Automounts have one exception: Claude Code doesn't refuse the path if you launched it from a directory under that host's automount. Even then, reads under that automount still go through the network path check.

Two kinds of path aren't treated as network paths: mapped drive letters and `\\wsl$` paths.